The `supplier-escape-to-alternate-source` skill in Anthropic's Claude for Manufacturing plugin explains why it needs `determination_made_at`, the timestamp dividing the root cause investigation from the handoff to sourcing. Without it the two segments collapse into one number, and the second, the dead time the chain actually eliminates, disappears behind an investigation that legitimately takes weeks. In the skill's illustration, cutting the handoff from two weeks to two days shows up even while the investigation still takes a week. One blended figure would hide which half moved.